**Letting a mid-tier agent ask a stronger model for help**

In Claude Managed Agents, a mid-tier model can do the work and still turn to a more capable model without leaving the current turn. These consultations are observable: each appears on the event stream, and its price can be worked out from the usage on the consulted model's thread. Code that reads them should also cope with the redacted delivery arm. The feature is the advisor, enabled by putting an advisor entry in the roster, as CJ Avilla's July 2026 Claude Cookbook recipe demonstrates.